At a dental office, one hygienist took an approved sick day and an assistant's day-off request is still waiting for a decision. The office manager wants to know how each shows up in pay, and whether Claude can see what they wrote with their requests.

In Anthropic's Small Business plugin, the payroll-prep skill pulls leave taken from Gusto with `list_time_off_requests`, for the period and with `status: approved`. Each approved day is paid as PTO (paid time off) or sick, not as worked, so the hygienist's day goes in as sick time. A pending request is a flag, so Claude raises the assistant's request with the manager. As for what the two wrote, the tool withholds notes, and the skill tells Claude not to ask for them.